`investigation-query`, the skill in Anthropic's claude-for-legal `employment-legal` plugin that answers questions against an open investigation log, sets a rule on citation. Its second instruction to Claude reads: "Always cite log entry IDs in the answer." A log entry ID identifies an individual entry in the investigation log. Fuller citation rules are held in the `internal-investigation` reference skill, which `investigation-query` tells Claude to load.